Henrik freelances for three clients and writes agent integrations in Rust. He wants a separate container for each client's service logins, and a small script that can make, view, change and clear out those containers instead of his growing pile of config files.

Managed Agents vaults are the objects that credentials sit under, and the Anthropic Rust SDK manages them through the beta accessor `client.beta().vaults()`. It has six methods:

- `create(VaultCreateParams)`: `POST /v1/vaults`
- `list(VaultListParams)`: `GET /v1/vaults`
- `retrieve(VaultRetrieveParams)`: `GET /v1/vaults/{vault_id}`
- `update(VaultUpdateParams)`: `POST /v1/vaults/{vault_id}`
- `delete(VaultDeleteParams)`: `DELETE /v1/vaults/{vault_id}`
- `archive(VaultArchiveParams)`: `POST /v1/vaults/{vault_id}/archive`

When awaited, `list` returns `Page<BetaManagedAgentsVault>` and `delete` returns `BetaManagedAgentsDeletedVault`. The other four return `BetaManagedAgentsVault`. Henrik's script calls `create` once per client.